Noor coordinates recordings for a radio station, and her folders mix audio clips with video files from live events. She asks which kinds of files Zoom's transcription service names in its documentation, and her developer adds a question about how often bulk jobs can be called.

The Scribe API reference in the Zoom plugin for Claude notes both points about the Zoom AI Services Scribe API. The audio and media formats called out in Zoom's Scribe docs are `WAV`, `MP3`, `M4A` and `MP4`, so Noor sorts her folders against those four. On request frequency, the OpenAPI description labels the batch job rate limit as `LIGHT`. The reference records only that label and gives no number of requests for it. Both items appear among the current limits and constraints that the reference observed in Zoom's sources.